Marisol drives a delivery route and speaks most of her prompts to Claude between stops instead of typing them. She relies on this every day and would like her real speech to help the people who build it, but she has no idea whether anything she says reaches them as audio.

Claude has an option for this: users can share recordings of their voice mode conversations and dictated prompts with Anthropic to help improve voice mode and dictation. Sharing is off unless she turns it on. It is available on Free, Pro, Max, and Ultra plans, currently only in Claude for iOS and Android. Marisol opts in by tapping "Allow" on the prompt that appears after her first voice conversation. The choice is managed afterwards under Settings > Privacy, where the setting is called Allow us to use your voice data.